**What's `caller` for on a browser `tool_use` block?**

It records who made the call. On browser tool use blocks in the Claude Messages API, the `caller` field has the type `ToolUseCaller` and indicates which party invoked the tool call. There are two possibilities: the model invoked the tool directly, or a server tool invoked it on the model's behalf. The field appears on blocks such as `BrowserLeftClickToolUseBlock`, `BrowserLeftMouseDownToolUseBlock` and `BrowserListTabsToolUseBlock`, next to `id`, `input`, `name` and `toolset_name`. Checking it lets you tell a direct call from one made through a server tool.